Silent invalidation is the dominant failure mode of Claude prompt caching: the cache stops being reused, and nothing calls attention to it. The risk is sharpest right after a change of model or effort level. Such a change can turn a healthy cache into a cost regression, and because the increase arrives together with the new setting, it resembles model behavior. The real cause is the broken cache, which shows up only when cache health is checked again.